Reading user management data, Compliance API records, plugins, connectors and the IP allowlist with one Enterprise Admin API key is possible through a single cross-API scope. Five groups of endpoints fall under it: all Admin API user management reads, all Compliance API reads, the Plugins API `GET` endpoints, the Connectors API `GET` endpoints, and the IP allowlist read endpoint. The last two are in beta. The scope that grants this combined access is `read:org_audit`.